`.claude/commands/review-pr.md` is a slash command file in the anthropics/claude-cookbooks GitHub repository. Its frontmatter, the block of settings at the top of the file, describes it this way:

```
description: Review an open pull request and optionally post the review to GitHub
```

The command takes one input, `$ARGUMENTS`, which holds the number or the URL of the pull request (PR) to be reviewed. Its stated task is to review the specified pull request and provide feedback, and posting that feedback to GitHub is optional.